A museum's Java backend needs exhibit captions for many objects. Its developer has been juggling a thread pool of individual Claude calls and would prefer to hand the work over once and get back something to track.

The Message Batches API does this: it accepts a batch of Messages API requests and processes them asynchronously. In the Java SDK, `client.messages().batches().create(...)` submits the batch, and each `.addRequest(...)` supplies a custom ID plus the message parameters.

```java
import com.anthropic.models.messages.batches.BatchCreateParams;
import com.anthropic.models.messages.batches.MessageBatch;

MessageBatch batch = client.messages().batches().create(BatchCreateParams.builder()
    .addRequest(BatchCreateParams.Request.builder()
        .customId("request-1")
        .params(BatchCreateParams.Request.Params.builder()
            .model("claude-opus-5-6")
            .maxTokens(16000L)
            .addUserMessage("Write a caption for a bronze age axe head")
            .build())
        .build())
    .build());

System.out.println(batch.id() + " " + batch.processingStatus());
```

The returned `MessageBatch` exposes `id()`, which later calls use to find the batch, and `processingStatus()`, which reports its current state.